**`tool-design.md` in the `build-mcp-server` skill**

The tool-design reference belongs to `build-mcp-server`, the entry-point skill of the `mcp-server-dev` plugin in the anthropics/claude-plugins-official GitHub repository. Its opening position is that the schemas and descriptions of MCP tools are prompt engineering. They land directly in Claude's context, and they determine whether Claude picks the right tool and passes it the right arguments. The reference also makes a claim about failures: most MCP integration bugs, it says, trace back to vague descriptions or loose schemas.